**`/resume` in the Claude Code agent view**

`/resume`, when typed in the agent view, changed in Claude Code 2.1.212, released July 17, 2026. It opened a picker of past sessions, and that picker included sessions that had been deleted from the list. The session the user selected was resumed as a background session. The change described applied to the command as used inside the agent view.